Does a binder's pose persist across seeds and models? The contact-persistence fraction and the spread in pose RMSD answer that for every design, next to the result of a self-association co-fold and the pLDDT/RMSD of a monomer refold. Leads carry one extra item: one or more proposed binding-dead mutants, with the scores they get on re-prediction. These checks form the Robustness section of the dossier template that ships with binder-gauntlet, a skill in Anthropic's life-sciences GitHub repository.